Switching platforms isn't an open route for a company that has a Business Associate Agreement (BAA) with Anthropic. With a BAA, neither Claude Models on Google Cloud (Google managed) nor Amazon Bedrock currently provides the feature that places safety data in a bucket held by the company or its customer. On Claude Platform, an organization that processes protected health information (PHI) gets no access by accepting the terms, BAA or not. The feature with these restrictions is Enterprise Frontier Safeguards (EFS), and offering it to customers is in beta.